Dana runs IT for a design agency and keeps a spreadsheet of who belongs to the company's Anthropic organization. She updates it by hand and wants a small Go tool that can look people up, change them, and take them out.

The Anthropic Go SDK (anthropic-sdk-go) covers this with the beta service `client.Beta.Organization.Users`. It has five methods, all under the path `/v1/organizations/users`: `Get` reads one user, `Update` changes one, `List` returns the organization's users, `Remove` takes one out, and `SignOut` signs one out.

Her tool cannot create people through this service, because `client.Beta.Organization.Users` has no `New` method. Invitations belong to a separate beta service, where `client.Beta.Organization.Invites.New` calls POST /v1/organizations/invites.